**Questions and answers: which setting controls an agent's web access in Claude Managed Agents?**

Claude Managed Agents is in beta (header `anthropic-beta: managed-agents-2026-04-01`). Settings in two places can affect the `web_search` and `web_fetch` tools: the environment that a session references, and the toolset defined on the agent.

*I set `allowed_hosts` on my environment. Does it affect the web tools?*
It does if the environment uses `limited` networking. In that mode the `allowed_hosts` list covers `web_search` and `web_fetch` too.

*What about `unrestricted` networking?*
An environment with `unrestricted` networking puts no limit on either tool.

*Can I add a `networking` block to a self-hosted environment to get the same effect?*
No. For `type: "self_hosted"`, the whole `config` is this object:

```json
{"type": "self_hosted"}
```

Neither `networking` nor `packages` applies to that type, and a self-hosted environment does not limit `web_search` or `web_fetch`.

*How do I narrow the web tools when the environment leaves them open?*
Configure them in the agent toolset. Each tool can be restricted separately with `allowed_domains` or `blocked_domains`, and a tool that the agent does not need can be turned off with `enabled: false`.

*Are those toolset options only for self-hosted setups?*
They work in both environment types. An agent whose sessions use a `limited` environment can carry per-tool domain rules as well, so when a site seems unreachable there, check both `allowed_hosts` on the environment and the tool's settings on the agent.